Two characters were swapped in the hostname when a recruiting agency hooked Claude up to its candidate tracker. The identifier is right. The developer has drafted a ticket requesting a full set of new tokens, just in case.

He can drop the ticket. When the domain is the only wrong value in a Claude Enterprise MCP tunnel install, the stage that gets credentials for the correct tunnel is skipped, and the fix has two parts.

First, an Owner reads the domain on the tunnel's page, and the developer edits `tunnel.domain` (Helm values) or `TUNNEL_DOMAIN` (the first host's `.env` on Docker Compose). Second, he goes directly to deploying the correct value, following the steps for his kind of server certificate, and tests the tunnel with a tool call. On a research preview tunnel, this needs release 3.0.0 or later.